# Decision guide: sign-in button or Linked billing button?

Claude Platform OAuth supplies two buttons with an identical design, so appearance does not settle which one a screen needs. The action that follows the click does.

| Question | Sign-in button | Linked billing button |
|---|---|---|
| Which feature does it serve? | Signing in with Claude | Linked billing |
| What does the `href` point to? | Your back end's route that starts the sign-in | Your back end's route that starts the approval |
| What is the sample `href`? | `/auth/claude` | `/claude/billing/link` |
| Which terms cover the Claude name and logo? | Linked Identity Terms | Linked Billing Beta Terms |
| Where are those terms? | anthropic.com/legal/linked-identity-terms | anthropic.com/legal/linked-billing-terms |

**Choose the sign-in button** when people should enter your application with Claude. Check the Linked Identity Terms before using the name and logo on it.

**Choose the Linked billing button** when the click should begin the Linked billing approval. The brand rules for this case are in the Linked Billing Beta Terms.

In both columns the destination is a route that you own. The two sample paths are relative links to your back end, and your server handles the request that begins each flow.

One more decision applies to either choice: whether the timing suits your release. Claude Platform OAuth is in beta, and Anthropic warns that it might not be suitable for production use. Its endpoints, its parameters and its behavior can all change while the beta lasts.